**Undoing a bad Managed Agents prompt without a deploy**

When an updated system prompt performs worse, a team using Managed Agents can return to the previous prompt without deploying anything. Each `agents.update` call produces a new immutable version under the same agent ID, which means the old prompt is still held server-side. Callers simply resume passing the earlier number when they open sessions. With the Anthropic Python SDK, that number goes in the `version` key of the `agent` argument to `client.beta.sessions.create`.

```python
client.beta.sessions.create(
    agent={"type": "agent", "id": AGENT_ID, "version": 1},  # back to v1
    environment_id=ENV_ID,
)
```